The `schema_enforcement_failed` stop reason never comes back from Claude Mythos Preview or from any Claude model numbered 5.5 or lower when a request uses structured outputs, the feature that constrains output to a JSON schema. A stop reason is the value in a response's `stop_reason` field. Code that branches on `schema_enforcement_failed` has nothing to catch while the request runs on Claude Haiku 5.5, Claude Fable 5.2 or another model in that range.